The Claude Academy video "Can you trust what AI tells you?" explains trust in AI through a comparison with a doctor. If your doctor recommended eating more carrots, you wouldn't question it, but before surgery you'd probably want a second opinion. The tutorial says that trust in AI works the same way, so the scrutiny you apply varies from one answer to another.